A security reviewer asks a teammate which credentials Anthropic's Long-Horizon Coding Agent Demo handles, and whether an Anthropic key must be supplied for the AWS deployment. The demo is the archived re:Invent 2025 project in anthropics/riv2025-long-horizon-coding-agent-demo, an agent that builds apps from GitHub issues.

ONBOARDING.md marks two environment variables as secret. `GITHUB_TOKEN` is required and is fetched from AWS Secrets Manager at runtime; if that fetch fails, the container exits with an error. `ANTHROPIC_API_KEY` is conditional: it is needed only for local runs, not when the agent runs on Bedrock. The cloud deployment sets `CLAUDE_CODE_USE_BEDROCK` to `1` to use the Bedrock endpoint instead.

So the reviewer's answer is that the key matters only for a developer running the agent on their own machine, for example:

```bash
make launch-local PROJECT_NAME=canopy
```

Local mode runs the Claude SDK directly, without GitHub integration or AgentCore.